An access token obtained through a Claude Tag `oauth2_jwt_bearer` credential may turn out broader or narrower than the access you requested. This can happen when the service doesn't read the requested scope from the signed JSON Web Token (JWT), since the JWT is the only place where Claude Tag sends it. The setting involved is the credential's optional `scope` field in `auth`, part of the Claude Tag API, which is in beta and open to Claude Enterprise organizations alone.